# Recipe: print Claude's status lines, then its answer (Python SDK)

**Goal.** A terminal script shows thinking titles, the short status lines that Claude streams while reasoning, followed by the reply. The feature is in beta on the Messages API.

**Ingredients.** A streamed call, `"display": "titles"` inside `thinking`, and the `thinking-display-titles-2026-12-01` beta, which each request must include.

```python
import anthropic

client = anthropic.Anthropic()

with client.beta.messages.stream(
    model="claude-opus-5-6",
    max_tokens=16000,
    betas=["thinking-display-titles-2026-12-01"],
    thinking={"type": "adaptive", "display": "titles"},
    messages=[
        {
            "role": "user",
            "content": "Design a fair shift schedule for a 12-person warehouse team.",
        }
    ],
) as stream:
    for event in stream:
        match event.type:
            case "thinking":
                print(event.thinking, end="", flush=True)
            case "text":
                print(event.text, end="", flush=True)
```

**How it works.** `client.beta.messages.stream(...)` supplies the streaming, and its `betas` argument names the beta. In the loop, events of type `"thinking"` hold titles in `event.thinking`, while events of type `"text"` hold the answer in `event.text`. Each title already ends in a newline, so printing with `end=""` puts one title per line.

**Continuing the conversation.** The thinking blocks from this response are ordinary `thinking` blocks. When they go back to the API, they go unchanged, following the same rules that govern returning any thinking block. Holding titles in place of a summary gives them no special handling.

**Cost.** The few lines printed by the `"thinking"` branch are not a measure of the bill. A request that uses titles is charged for the full thinking tokens.